Before deciding a Claude Enterprise setting for their own company, learners in "Deploying Claude Enterprise with Confidence" watch the same decision play out on a concrete organization. The Claude Academy course uses one example from start to finish for this purpose. That example is not a real business but an invented company named Pluto.